When an insurance company's bot picks up the phone and the caller is also an AI agent, what is the most elegant way to settle the matter? Aaron Dignan, VP of Product & AI at the personal finance app Rocket Money, posed that question in an Anthropic Q&A, calling the coming situation a "genuinely interesting game theory." The caller in his scenario is the company's own agent, the Claude-based assistant Rowan. How Rocket Money will pressure the system, and how the system will respond to consumers' benefit, is something Dignan said he looks forward to watching.